Retrieval Augmented Generation (RAG), which fetches information relevant to the current query instead of placing all context in each prompt, has three demonstrated benefits for Claude support use cases. It has been shown to increase accuracy, to reduce response times and to reduce API costs. These results apply to systems with extensive context requirements, where the chatbot draws on a large body of information.